**Tool runner iteration and unparseable input**

The tool runners (beta) in the Python and TypeScript Claude SDKs surface a JSON parse error from their iteration when an `eager_input_streaming` tool produces input that cannot be parsed at all. The handler therefore wraps the loop over the runner. As with the Python stream, the error is raised before the `tool_use` block completes, which leaves no `tool_use_id` for a `tool_result` to reference. Recovery consists of re-issuing the request, with a cap on retries.